**I'd like to try the Our World in Data plugin from the Claude marketplace, but I assume I have to sign up for a key somewhere first, the way I've had to with other data tools. Is that right?**

No, that assumption doesn't hold here. The Our World in Data plugin in the Claude marketplace needs no API key, and its listing says so in three words: "No API key." That statement closes the plugin's description, which covers searching Our World in Data's published charts, explorers and articles, fetching the data and metadata behind them, embedding charts, and citing the original sources. The listing, found at claude.com/marketplace/plugins/our-world-in-data, offers an "Add to Claude" link.